**Symmetric, generated, encrypt/decrypt**

Claude's customer-managed encryption keys (CMEK) feature expects a Google Cloud KMS key that is symmetric and meant for encrypting and decrypting. Someone filling in the **Create key** form in the Google Cloud console picks Generated key under Key material, Symmetric encrypt/decrypt under Purpose, and Google symmetric key under Algorithm. Someone scripting the key with `gcloud kms keys create` expresses the key type in a single flag:

```bash
--purpose=encryption
```